Comparing several embeddings vendors before committing to one is the step Anthropic advises for developers building with Claude. A team adding product recommendations and a team building search over source code may have different needs, so the goal is the best fit for the particular use case. That advice holds even though Anthropic's own guide to embeddings (numerical text representations for measuring semantic similarity) is written around a single provider, Voyage AI by MongoDB.